# Proposal: freeze request settings when a session is created

**Context.** Our travel-planning assistant calls the Claude API with prompt caching, which helps only when the start of a prompt is byte-for-byte identical to a recent request. Several modules currently edit each request on its way out. Cache diagnostics, which compares a request with the previous one and returns a `cache_miss_reason.type`, shows what such edits cost.

**Change.** A session object resolves the settings below once and reuses them on every turn.

| Setting | Rule | Type reported when broken |
| --- | --- | --- |
| `model` | The router picks once, for example `claude-opus-5-6`. The cache is per model, so a router decision, A/B test or fallback mid-conversation changes the request. | `model_changed` |
| `system` | Stored as a byte-stable constant, with no timestamp or request ID interpolated. | `system_changed` |
| `tools` | Same list and order each turn, with `input_schema` JSON serialized deterministically, such as with sorted keys. | `tools_changed` |
| `tool_choice`, `thinking`, `context_management`, `output_config`, `output_format`, active `anthropic-beta` headers | Constant for the lifetime of the cached conversation. | `unavailable`, when `model`, `system` and `tools` match |

**Values that must vary.** The current time and the request ID go into the `user` message about to be sent.

**Review notes.** An unchanged set of tools is not sufficient, because a different order or an unstable schema serialization is reported just as an added or removed tool would be. The last table row needs the most care in review: `unavailable` has other causes too and does not name the parameter that differed, so freezing those settings removes a class of problems that would otherwise need manual comparison.